**`response` on `user.mcp_elicitation_response` (Managed Agents on Amazon Bedrock, beta)**

`response` holds the answer given to an `agent.mcp_elicitation`, the event through which an MCP server asks a person to act. Its types are `accept`, `decline` and `cancel`, and more types can be added. When a client reads a `response` whose type it does not recognize, it should treat the elicitation as answered.